A software consultancy's developer is building a dashboard that links each allow or deny decision on engineers' Claude requests to its log line. She also plans to split the conversation identifier on dashes to extract meaning.

Her service is an AI security server for Inference hooks, the Claude Enterprise feature in which Anthropic posts JSON frames and receives verdicts. For correlation, `request_id` is the field to use. It is an opaque per-frame identifier, and it equals the `webhook-id` header, so header logs and body logs can be joined on it.

The splitting plan should go. `session_id` is an opaque conversation identifier that shouldn't be parsed, and it can be null. For Claude Code it is a best-effort, client-asserted session identifier, meaning the value comes from the client. She can store it whole and group by it when it is present.